`ANTHROPIC_WORK_SECRET` carries the work-item secret, the per-session credential Anthropic issues in Claude Managed Agents self-hosted sandboxes. How it reaches the code depends on the worker pattern. An in-process worker reads the secret from the claimed work item on its own. In the sandbox-per-session pattern, where each session gets its own sandbox, you forward the secret into that sandbox through this variable. Alternatively, pass it explicitly as `work_secret=` (Python), `workSecret` (TypeScript) or `WorkSecret` (Go).